For a museum's digitization project, a Go developer is replacing a hand-built job queue that sends catalog cards to Claude in batches and stitches the answers together. She wants the agent to plan that fan-out itself, and she is listing what her requests must carry before she deletes the queue.

Dynamic workflows in Claude Managed Agents replace the queue. The agent writes a workflow, which is a program that runs many agents and combines their results, and each execution is called a workflow run. Two things are needed. In the Go SDK, the switch is the `Workflows` setting in the agent's `Multiagent` block. The other requirement is a beta header, with exactly this value:

```
managed-agents-2026-04-01
```

Using dynamic workflows and workflow runs requires that header. The feature is in beta on every model, so no model choice lets her omit it.